**Q: Simple knob for how deeply the agent thinks? Python Agent SDK.**

Use `effort`. Version 0.1.36 of the Python Claude Agent SDK added an `effort` field to `ClaudeAgentOptions` for controlling thinking depth. In that release it supported four string values: `"low"`, `"medium"`, `"high"` and `"max"`.

```python
from claude_agent_sdk import ClaudeAgentOptions

options = ClaudeAgentOptions(effort="high")
```

The field needs SDK version 0.1.36 or later, so upgrade first if your installed package is older. The same release also added a separate `thinking` field to `ClaudeAgentOptions` for fine-grained control over extended thinking, while `effort` lets you pick a depth by naming one level.